Supervision routing in the client-letter skill, from the legal-clinic plugin in Anthropic's claude-for-legal repository, follows `~/.claude/plugins/config/claude-for-legal/legal-clinic/CLAUDE.md`. Routine correspondence may or may not be a flag trigger, depending on the supervision style the professor chose. If the style is lighter-touch, routine letters go out after student review without a queue step. If it is formal queue, even routine letters queue.